If a whole team on a Claude Enterprise plan finds its usage paused mid-month, the team's shared monthly amount may have run out. There are two ways back: wait for the reset at the new month, or have an admin increase the amount, after which members can message Claude again with no wait. This shared amount is the group's pooled budget, a beta feature for Enterprise organizations.